**Amplitude, Mixpanel, Omni, PostHog, Sigma, and ThoughtSpot**

Six companies, Amplitude, Mixpanel, Omni, PostHog, Sigma, and ThoughtSpot, appear together in an Anthropic announcement dated November 10, 2026. Anthropic introduced the list with the word "include" and identified them as partners for its product for working with company data in Claude. That product launched in beta as Claude Dashboards and is now generally available as Claude Data.